**Q: Edge case. My Claude Code mod spawned a subagent and later resumed it with `$.session.send`. The user hits Esc, then the subagent finishes before the user types anything. Is the completion lost?**

It isn't lost. When a subagent that your mod spawned and later resumed with `$.session.send` finishes after the interruption but before the user's next input, its finish notice waits. The notice reaches the conversation after that input arrives, so your mod needs no retry logic for it. Queued prompts behave differently: one from `$.prompt.submit` that is still in the queue is dropped and has to be submitted again. The held finish notice requires Claude Code v2.1.304 or later.